To find a fix for a funnel problem, an agent needs usage data as well as code. In Pendo's design, the agent first examines funnel metrics, session replays and click data, and afterwards reviews the code files that sit between the funnel steps. It reaches the usage data through MCP tools, which Pendo supplies on each run over a customer's codebase. Zain Lakhani, Pendo's Chief AI Officer, described this as what happens behind the scenes in Novus, which runs on Claude Managed Agents.